Data retention for Agent Skills follows Anthropic's standard data retention policy. Agent Skills are modular capabilities that package instructions, metadata and optional resources such as scripts and templates for Claude. Two kinds of data are retained under that policy: Skill definitions and execution data. The standard policy applies because the feature is not eligible for zero data retention (ZDR), so ZDR arrangements do not cover it.